**How to add a SessionStart hook to a Claude Code plugin**

These steps follow the hook-development skill in Anthropic's plugin-dev toolkit. A SessionStart hook runs when a Claude Code session begins, and it loads context and sets the environment.

1. **Create `hooks/hooks.json`.** Plugins define their hooks in this file. Each event, such as PreToolUse, Stop, or SessionStart, lists entries that hold a `matcher` and a `hooks` array, and the plugin format wraps the events in a `hooks` field.

```json
{
  "hooks": {
    "SessionStart": [
      {
        "matcher": "*",
        "hooks": [
          {
            "type": "command",
            "command": "bash ${CLAUDE_PLUGIN_ROOT}/scripts/load-context.sh",
            "timeout": 10
          }
        ]
      }
    ]
  }
}
```

2. **Build the command path from `${CLAUDE_PLUGIN_ROOT}`.** The skill says to always use this variable in hook commands for portability.

3. **Use the environment inside the script.** Command hooks, which execute bash commands, can read `$CLAUDE_PROJECT_DIR` for the project root path and `$CLAUDE_PLUGIN_ROOT` for the plugin directory. `$CLAUDE_CODE_REMOTE` is set if the session runs in a remote context. `$CLAUDE_ENV_FILE` exists for SessionStart only.

4. **Persist variables.** Appending an export line to that file is the special capability of SessionStart:

```bash
echo "export PROJECT_TYPE=nodejs" >> "$CLAUDE_ENV_FILE"
```

The skill's `examples/load-context.sh` shows a complete script.

5. **Expect company.** Hooks from a plugin merge with the user's own hooks and run in parallel with them.